A freelance illustrator arriving in a new country needs a bank account quickly and dreads forms and a trip to a branch. Anthropic's customer story about bunq speaks to that worry. bunq uses Claude to automate verification processes during onboarding, and according to the story, account opening that once took days of paperwork and branch visits now takes 5 minutes. bunq's Machine Learning Engineering Lead described how new users react: "We hear from new users all the time that they're amazed at how quick and seamless the experience is." The lead added: "For them, it's not just about speed, it's about freedom. Instead of waiting days or visiting a branch, they're up and running in minutes."